The build-connector skill in Anthropic's Small Business plugin singles out one part of explaining how a custom connector can fail as the important one: teaching the owner to recognize the failure. Its example tells the owner that if work orders ever show as zero and that seems wrong, the cause is probably the connector and not the data. An owner who knows this sign can spot the breakage instead of trusting a wrong answer.